**A teammate told me to cap our Agent Skill's main file at 1,000 lines. Is that the right number, and where does the overflow go?**

The number is lower: keep the body of `SKILL.md` under 500 lines for optimal performance. Start splitting as you get close to 500, moving content into separate files in the Skill's directory.

The design behind this is called progressive disclosure. `SKILL.md` works like the table of contents of an onboarding guide: it gives Claude an overview and points to detailed material, which Claude opens only when the task calls for it. A PDF Skill, for instance, can keep its quick start in `SKILL.md` and move the form-filling steps and the advanced reference into files of their own.